**Does the hill-climbing working directory have to live under `.claude/`?**

*Our repo keeps all eval material in `evals/`, and I'd prefer not to add a hidden folder.*

No. `.claude/hillclimb/<flow-name>/` is a reasonable default for the `/claude-api hillclimb` loop, but the working directory can go wherever fits your repo. What you shouldn't skip is keeping the state on disk. Improving a Claude-powered app against an eval takes multiple rounds, possibly across multiple sessions, and files on disk survive an interruption and let you see the history of what was tried. If you start fresh in a new location, keep the default file and field names inside it, since the report generator reads that tree directly.